**Q: First Claude API project here. My prompt looks bloated. How do I decide whether cutting it would make responses arrive sooner?**

Work through three questions about your own code. What does the prompt hold today? What could be removed? And which part of the wait would a shorter prompt actually move? The third is what ties the cleanup to latency, so answer it before you start deleting. `/claude-api latency-optimize` covers this under its Input tokens lever and answers for your code first. Where the prompt text itself turns out to be the lever, it also applies the `prompt-audit` subcommand, read-only, to find instructions that are dated, repeated or contradictory. Any cut stays a proposal until an eval and a timing measurement back it.